`ant beta:agents:versions list` lists the versions of a Claude Managed Agents agent (beta), identified by `--agent-id`. In a script for Anthropic's `ant` CLI, that ID can come from `ant beta:agents list`, limited to one bare ID and captured in a variable. The second command here keeps only `version` and `created_at` and prints the results as JSON lines.

```sh
FIRST=$(ant beta:agents list --transform id -r --max-items 1)
ant beta:agents:versions list --agent-id "$FIRST" --transform '{version,created_at}' --format jsonl
```